Deleting one entry from `tools` on a late turn of a Claude Messages API conversation looks like a small change, yet it invalidates the prompt cache for the entire conversation. The reason is ordering: `tools` is the first part of the cached prefix. An application whose tool needs shift between turns can preserve that prefix by adjusting availability without touching the array. The beta feature for this, enabled by a beta header on models that support mid-conversation system messages, is called mid-conversation tool changes.